**Comparison: Three Ways to Find a Person with the Glean Plugin for Claude**

The Glean plugin, listed in the Claude plugin marketplace on claude.com, lets people search their company's knowledge, chat with Glean Assistant, and discover and use the skills and connected tools their organization has available. Three of its components locate people, and they differ in where the search begins.

| Component | Type | Starting point | What it identifies |
|---|---|---|---|
| code-owners | Skill | A specific code area | Who owns, maintains or has expertise in that area |
| find-expert | Skill | A topic, technology or internal system | Subject matter experts |
| people-finder | Agent | A role, expertise, activity or organizational relationship | People who match |

The narrowest of the three is code-owners. It is meant for someone who asks who to talk to about a system, who should be asked for a code review, or who has been actively working in a codebase.

With find-expert, the subject need not be a piece of code. The skill combines real expertise signals to reach its answer, namely code contributions, authorship of documents, and activity in meetings or discussions.

The people-finder agent accepts the widest range of criteria. Expertise is one of them, alongside role, activity and organizational relationship, and the agent relies on employee search together with activity signals.

A question about who should review a change therefore fits code-owners. A question about who knows a technology well fits find-expert, and a question about who holds a particular role fits people-finder.